**A customer's request came back 402 mid-demo. What are my options for getting them an answer from Claude anyway?**

With linked billing (beta), a request refused before Claude starts replying bills nobody. Repeating it unchanged won't help for a `402` or `403` while the cause lasts; a new connection's first seconds are the exception.

You can pay for it yourself. Resend as your operator service account, not with the customer's access token, and set:

```json
{
  "billing_policy": {
    "bill_to": "self"
  }
}
```

Requests that send `billing_policy` need the beta header `user-profiles-billing-2026-10-01`. This route is closed to an organization that Anthropic has limited to billing customers, since it can't pay for requests itself.